Signing in from a terminal is how a developer gives credentials to the beta Anthropic Terraform provider for a first apply. The provider uses a profile, meaning a named configuration file that holds a saved login. One caution: an exported `ANTHROPIC_AUTH_TOKEN` or `ANTHROPIC_API_KEY` overrides what the profile holds, so `unset` whichever one is present. The `ant` CLI command that saves the login in the profile is:

```bash
ant auth login
```